**When backend habits don't carry over**

Every internal service at Daniel's insurance-quoting company authenticates by trading an ID and secret for a token, with no person involved. He plans to have Claude do the same with the company's new remote MCP server, a server that people use in Claude as a connector.

That flow is OAuth's machine-to-machine `client_credentials` grant, and Claude's OAuth client doesn't support it for remote MCP servers. The alternative is Anthropic-held client credentials, the `oauth_anthropic_creds` authentication type. It is OAuth 2.0 in which Anthropic holds the client credentials, and it is consent-gated, unlike the unattended grant that Daniel had in mind.

To use it, Daniel enters the OAuth client in the developer portal. It works for listings with a Universal URL or Multiple URLs, and it doesn't work with a URL pattern.